**Briefing: the scope of the slack-gif-creator skill**

*What it is.* The slack-gif-creator skill is one of the skills in Anthropic's anthropics/skills GitHub repository. A skill is a folder of instructions, scripts and resources that Claude loads dynamically for a specialized task, and this one concerns animated GIFs for Slack.

*What it provides.* The skill lists three things. Knowledge covers Slack's requirements and animation concepts. Utilities are GIFBuilder, validators and easing functions. Flexibility means that the animation logic is written with the drawing primitives of PIL, the Python imaging library.

*What it leaves out.* There are no rigid animation templates or pre-made functions. Emoji font rendering is excluded because it is unreliable across platforms. No library of pre-packaged graphics is built in.

*Animation concepts.* Eight are described: explode/particle burst, zoom, slide, fade in/out, spin/rotate, bounce, pulse/heartbeat and shake/vibrate. Claude is encouraged to mix them, for instance pulsing with sliding or bouncing with rotating.

*User uploads.* When a user supplies an image, the skill has Claude load and work with it through PIL. Whether the picture goes into the GIF directly or serves just as inspiration is interpreted from the user's request.

*File size.* The optimization strategies are conditional. Only when asked to make the file smaller is Claude told to implement a few of five methods: cutting frames through a shorter duration or 10 FPS in place of 20, dropping from 128 colors to `num_colors=48`, going from 480x480 to 128x128, passing `remove_duplicates=True` to the `save()` method of GIFBuilder, or enabling emoji mode with `optimize_for_emoji=True`, which auto-optimizes.